**`claude-lock.json` in Claude Managed Agents**

`claude-lock.json` holds the resource IDs that result from syncing Claude Managed Agents definitions with the `ant apply` CLI command. Agents and environments (the sandboxes) are version-controlled definitions written as files, such as `agents/<name>.md` and `environments/<name>.yaml`. Keep the lockfile beside them, and commit both in a repo, because without it the next `ant apply` creates duplicates. Name the files explicitly, never `.` or a directory, and upgrade `ant` if it is older than 2.18.0.

```sh
ant apply agents/<name>.md environments/<name>.yaml
```